The `/demand-received` skill in the claude-for-legal litigation-legal plugin tells Claude to load two files in addition to the incoming demand letter:

```
~/.claude/plugins/config/claude-for-legal/litigation-legal/matters/_log.yaml
~/.claude/plugins/config/claude-for-legal/litigation-legal/CLAUDE.md
```

The first, `_log.yaml`, is the matter log used for the portfolio cross-check. The second, `CLAUDE.md`, supplies three things: risk calibration for the merit assessment, the dispute landscape (whether the sender is a frequent adversary), and demand-letter practice, meaning house tone and response defaults.